**Keeping workspace sessions from being enumerated over MCP**

Every session in a workspace would become enumerable to the calling model if an MCP server offered an unfiltered session listing. The Claude Managed Agents quickstart at `managed-agents/mcp-server-typescript` in anthropics/claude-quickstarts avoids this by registering no such tool. Anyone extending the server to list sessions is told to do it only under one condition: apply the same allowlist filter that `listAgents` uses, where the allowlist is the set of agent IDs in `ALLOWED_AGENT_IDS`. The endpoint held back for this reason is `sessions.list`.